A nonprofit's volunteer developer runs a cleanup job that deletes Claude's setup from old Slack conversations, and the log shows a mix of 404 and 400 responses. She needs to decide which ones matter.

The job calls the Claude Tag Remove Slack Channel endpoint, `DELETE /v1/organizations/claude_tag/slack_channels/{id}`, which is in beta. As soon as a removal request returns, the channel's identifier returns 404, so when her job retries a removal that already went through, that retry gets 404. Two kinds of target produce 400 instead: a group direct message, and a channel holding configuration that this API does not manage. A 400 carrying `error.details.error_code` `slack_channel_enabled` is a separate case, meaning `enabled` still resolves to `true` for the channel. Her job can treat a 404 on retry as a finished removal and report the 400s for review.